Where an agent runs decides whether it can keep information between Claude Managed Agents sessions. Four platforms provide the capability, each in beta: Claude Models on Google Cloud (Anthropic managed), Claude Platform on AWS, Amazon Bedrock and the Claude API. A team that pairs a self-hosted environment with either the Anthropic-managed Google Cloud offering or Claude Platform on AWS goes without it for those sessions. The feature these rules govern is the memory store.